**What kind of object comes back from the Bedrock get-session call?**

You receive a `BetaManagedAgentsBedrockSession` object. That is the return type of Get Session (Amazon Bedrock), the beta Claude API endpoint at `GET /anthropic/v1/sessions/{session_id}`, and it describes one Managed Agents `session` on Amazon Bedrock.

In the JSON, the object identifies itself through its top-level `type` field, which holds the value `session`. A shortened view of the example 200 response looks like this:

```json
{
  "id": "sesn_011CZkZAtmR3yMPDzynEDxu7",
  "status": "idle",
  "type": "session"
}
```

So `BetaManagedAgentsBedrockSession` is the name of the object type, while `"session"` is the string you will see in the payload's `type` field.